**Deciding whether an AI system needs an impact assessment**

A company's own trigger criteria are not the only test for requiring an AI impact assessment. Five questions are asked in every case. Does the AI make or materially influence a decision about a person, such as employment, credit, access, pricing or content moderation? Does it process individuals' personal data? Is it customer-facing instead of purely internal? Is the company deploying a third-party model? Is the use case in the elevated or high governance tier? This screening is Step 0 of the `aia-generation` skill in the ai-governance-legal plugin of anthropics/claude-for-legal.